**Q: A colleague told me the clinical-trial-protocol skill always excludes anyone with HIV. True?**

Not always. Under active infections, Anthropic's clinical-trial-protocol skill in anthropics/healthcare lists "HIV (or controlled acceptable)", so the drafted protocol can treat controlled HIV as acceptable. The same category covers active hepatitis B/C, with the testing and controlled status specified, and active systemic infection requiring IV antibiotics.

A separate exclusion category deals with prior therapy. It covers a prior same or similar intervention, recent chemotherapy, targeted or investigational therapy (with the washout period specified), recent radiation to the target, recent major surgery, and recent immunotherapy or biologics. Claude writes 3-5 prior therapy criteria and 2-3 active infection criteria.